Subscribing to session and vault lifecycle events, and having `mcp_oauth` credentials in a vault refreshed in the background, became possible on the same day, May 6, 2026. Both changes applied to Claude Managed Agents, the harness that runs Claude as an autonomous agent and that launched in beta the previous month. The subscription mechanism is called webhooks, and the credential feature is vault credential background refresh.